Yusuf built a Model Context Protocol (MCP) server whose tool list depends on who is signed in. After his company put a shared gateway in front of it, one colleague reported seeing another colleague's tools. His responses said how long to cache but nothing about who could.

In MCP proposal SEP-2549 (created 2026-04-09, Final), `cacheScope` controls who may cache a response, analogous to HTTP `Cache-Control: public` versus `Cache-Control: private`. It accepts `"public"` or `"private"`, and it defaults to `"public"` if absent. Omitting it therefore allows shared caches to serve the response to any user, which explains the report.

The fix is to set the field explicitly on the `tools/list` result:

```json
{ "ttlMs": 60000, "cacheScope": "private" }
```

Yusuf should verify the default against the current MCP specification, since the proposal omits later changes.